# Decision guide: sign out, remove, or disable a Claude Enterprise member

A Claude Enterprise admin has three ways to cut off someone's access, and each has a different effect.

**Choose sign-out when the person should be able to return.** Signing a member out everywhere (in beta, through the Admin API) ends their sign-in sessions, trusted devices, and OAuth tokens for your organization. Nothing stops them from signing in again immediately. The operation is available whichever single sign-on mode your organization runs.

**Choose removal when the person should stay out.** Call `DELETE /v1/organizations/users/{user_id}`. If your identity provider manages membership through SCIM provisioning, this call returns 400.

**Choose disabling the identity provider account** as the other way to keep someone out, if your organization requires single sign-on. On its own, this step might leave sessions that are already open still running.

**For a full lockout, combine them in this order:**

1. Sign the person out of your identity provider.
2. Sign them out of Claude.
3. Remove them from the organization or disable their identity provider account.

**Has the person not joined yet?** Then there is no member to remove, only a `pending` invite, which is an invite that has not been accepted. Withdraw it. On a plan with a finite seat pool, that invite has been holding a seat, which is freed by withdrawal or by expiry. On a plan without a seat pool, the invite consumed nothing.